**Making a Claude Code plugin portable**

Portability in a Claude Code plugin comes down to three recommended habits. Paths are kept relative, with no exceptions. Environment variable substitution is used. One variable, meant for portable paths, is used everywhere:

```
${CLAUDE_PLUGIN_ROOT}
```

These three habits appear under the "Portability" heading of the best practices in the README for plugin-dev, Anthropic's Plugin Development Toolkit, which says all of its skills emphasize them.